**First run versus later runs of morning-plant-pulse**

The morning-plant-pulse skill (Claude for Manufacturing plugin) keeps a single Operations Command Center dashboard for each site. Which path a run follows depends on a lookup it performs every time, because a scheduled run begins with no memory of previous ones. It checks the `## Dashboards` line on the Open work page, then does an `Artifact` `list` for the exact title "<Site>: Operations Command Center". Only when neither turns anything up is it a first run that creates the dashboard.

| | First run | Run with an existing dashboard |
|---|---|---|
| Day records written | Back-fill: one for every day the planning, production and downtime exports fully cover | Its own day only |
| Partly covered days in the back-fill | Written `data_complete: false`, so they show as gaps rather than bad days | No back-fill |
| Storing records | `batch` against the new URL | `read` the dashboard, `query` `pulse_days`, `set` the day record |
| Publishing | With `capabilities: {db: {}}` and the fixed title | To the same `url`, with the trend computed in code from stored records |
| Afterwards | Write the URL to the `## Dashboards` line, then `open` the dashboard | — |

Back-filling applies when the exports span several production days, and it lets the trend open with history.

A re-run for a day already reported follows the existing-dashboard path. It overwrites that day's record by key and updates the same page, adding neither a second record nor a second dashboard.

The plugin also limits who publishes. Only the pulse publishes the Operations dashboard, while `daily-production-report` run alone, and Chain 4, offer their page in the conversation. The stated reason is that two dashboards with the same numbers end with a meeting arguing about which is right.